Review first, bucket second, key third: a platform follows that order for a workspace already linked to one customer's user profile, provided it is not on Legacy zero data retention (Legacy ZDR). The review covers what will change, plus when and where Access Transparency turns on if traffic is flowing through the workspace. Attaching the bucket and any customer key goes through the Claude Admin API and requires a credential able to attach storage. A customer's key must be in place before any request is sent. Together these steps turn on Enterprise Frontier Safeguards (EFS).